**The `decision` field accepts only `"block"`**

`decision`, at the top level of a Claude Code hook's JSON output, has exactly one value: `"block"`. It's paired with a `reason`:

```json
{
  "decision": "block",
  "reason": "Test suite must pass before proceeding"
}
```

To let the action proceed, leave `decision` out of the JSON, or exit 0 without printing any JSON.